A US disclosure of an invention less than one year old calls for a warning, and so does any public disclosure when foreign rights are in scope. In either situation Claude is instructed to mark the top of its invention screen with the label "time-sensitive." The rule appears in `invention-intake`, the skill that triages invention disclosures within the ip-legal plugin of Anthropic's claude-for-legal repository.